**Standalone Claude Console organizations and the Compliance API rate limit**

A standalone Claude Console organization is one with no parent organization. The Claude Compliance API normally assigns its limit of 600 requests per minute to a parent organization, so in the standalone case the budget is attached to the Console organization itself. All of that organization's Admin API keys spend from the same 600 requests, whichever `/v1/compliance/*` endpoints they call. Exceeding the budget within a 1-minute window returns 429 Too Many Requests.